**Plugin missing entirely on the SSH host**

*Q: It's not just the hooks. The whole plugin is absent in my Claude Desktop SSH remote session. When does that happen?*

A: Claude Desktop skips copying a plugin altogether in cases like these:

- The plugin's manifest declares hooks, and either the plugin's hooks have to stay on the device or the device runs a version older than Claude Desktop 20.3155.0.
- The device's Claude Code managed settings are the only thing that installs the plugin and turns it on.
- The session starts through a launcher on the host that finds Claude Code by itself, and the host's managed settings don't name that launcher.

A launcher that the host's managed settings do name is different: with it, hooks are copied.